# Worked Example: A Status Poster for Zoom Team Chat

A developer is building a browser demo that lists Zoom Team Chat channels and posts a status update to one of them. The update should appear as the user and stay within that user's channel membership. The reasoning below applies the team-chat skill of the partner-built Zoom plugin, found in Anthropic's knowledge-work-plugins repository on GitHub.

**Picking the API.** The skill's decision checklist has two branches. Posting to a channel as a bot and handling slash command interactions calls for the Chatbot API. Posting as the user while respecting the user's channel membership calls for the Team Chat API. This demo matches the second branch.

**Picking the scopes.** Scopes are the named permissions on a token, and the skill lists two as typical for the Team Chat API:

```
chat_message:write
chat_channel:read
```

The second one is for listing channels, which the demo's channel list requires, so the developer requests both.

**Wiring OAuth.** An early version had the developer pasting values by hand between steps. The skill recommends that browser demos complete OAuth end-to-end in the app to avoid copy/paste mistakes, so the developer rebuilds the flow as state verify -> callback -> code exchange -> token store.

**Reading an error.** Suppose that a call then returns "invalid access token". Team Chat API calls need a user token that has the right scopes, and the skill attributes this error almost always to missing scopes or the wrong app type. The developer therefore checks that both scopes are present and that the app type is correct.